As "Automatically approve" rolls out as the default mode on Claude Team plans, one organization setting comes into effect and decides whether new chats and Claude Cowork tasks can open in that mode. It stays on unless it's switched off directly or **Allow "Automatically approve" mode**, which governs members' access to the mode, has been disabled. The control is named **Start new tasks in "Automatically approve" mode** and sits in **Organization settings > Capabilities**.